An office manager who runs several automated assistants wants to change their behavior by typing a message, without letting everyone in the channel rewrite the rules. Shahboz Ibragimov of Anthropic's Japan team built a coordinator agent that handles such changes. It is the sixth member of the Nakama, his fleet on Claude Managed Agents, and his October 2026 article calls it the fleet's operations manager.

The coordinator updates the other agents' instructions and the shared knowledge base between runs. When Ibragimov wants an agent to work differently, he writes what he wants in plain language in the Nakama's Slack channel. The coordinator checks that channel every 15 minutes or so, picks up the request, and makes the update. In his setup, only he can post requests for changes to agents' instructions and system prompts.